A library-catalog vendor has merged two teams into one Claude workspace. Its Python tooling must now allow more requests on Claude Opus 5.5 and drop the workspace's old input-token cap, ideally in a single call.

The Python SDK's `update` method for the Rate Limits API does both. The rate limit ID, which identifies the group, goes first as the positional argument:

```python
client = anthropic.Anthropic()

entry = client.organization.workspaces.rate_limits.update(
    "rlt_01NwFawrTvAijwqn8AjKVBPS",
    workspace_id="wrkspc_01JwQvzr7rXLA5AGx3HKfFUJ",
    limits=[
        {"type": "requests_per_minute", "value": 2000},
        {"type": "input_tokens_per_minute", "value": None},
    ],
)
```

Requests per minute becomes 2,000, and `None` clears the input tokens per minute override. Here the ID names the Claude Opus 5.5 group, which covers Claude Opus 5.6 too, so both models are affected. IDs differ among organizations. The client needs an Admin API key, and this operation is unavailable on Claude Platform on AWS.